**Q: Got my query embedding. How do I pull the best matches and print them?**

In the Claude Academy course "Claude with Google Cloud's Vertex AI", the final step of the RAG (retrieval-augmented generation) flow calls `search` on `store`, an instance of the course's custom `VectorIndex` class. The Python code is:

```python
results = store.search(user_embedding, 2)

for doc, distance in results:
    print(distance, "\n", doc["content"][0:200], "\n")
```

`user_embedding` is the numerical embedding of the user's question. The call returns the two most similar chunks along with their cosine distance scores. Each result is a pair of `doc` and `distance`, and the loop prints the score followed by the first 200 characters of the chunk's text. A lower distance means the chunk is more similar to the query.